**Q: I'm tweaking my system prompt wording constantly and don't want to start a new session for each tweak. Can the Python Agent SDK rebuild it every time?**

Yes. By default Claude Code records the system prompt on a session's first request and reuses it. In the Claude Agent SDK for Python, setting `snapshot` to `False` makes it rebuild the prompt on every request instead. The key goes in the `{"type": "preset", ...}` or `{"type": "custom", ...}` dict that you pass as `system_prompt`:

```python
from claude_agent_sdk import ClaudeAgentOptions

options = ClaudeAgentOptions(
    system_prompt={"type": "custom", "prompt": "You are a release bot.", "snapshot": False}
)
```

Two version conditions apply. The setting requires Claude Code CLI 2.1.257 or later. Before CLI 2.1.265, a session with an `append` or custom prompt recorded it only when `snapshot` was True.